A compliance reviewer who wants to know whether an uploaded spreadsheet was marked Confidential when a member added it to a claude.ai chat or project can look for the answer in the Compliance API. Four kinds of file are covered: PDF, PowerPoint, Excel, and Word. No configuration on the Microsoft Purview side is needed, because the label is taken from the uploaded file. These classifications come from Microsoft Purview Information Protection and are called sensitivity labels, or MIP labels. Claude Enterprise organizations receive them through the Compliance API as a beta feature.